**My understanding is that the Samsara MCP plugin for Claude only answers one-off questions. No scheduling, no alerts. Correct?**

That's mistaken, because the plugin's listing in the Claude marketplace includes both. Samsara MCP, which connects Claude to a Samsara account, lets you schedule recurring work, with a Monday safety review and a pre-dispatch check given as examples. You can also set up alerts for the issues you need to catch early. The examples named for alerts are hours of service violations, safety events and vehicle faults. Neither set is presented as a complete list; both illustrate the kind of work and issues covered.